**Auditing what Claude Tag read-only mode leaves open. Are channel rules included in the lock?**

They aren't. A channel rule applies a Claude Tag Bundle in many channels at once, and read-only mode doesn't cover these rules. A person who sets one can still give Claude a Bundle's access in a channel while the mode is on.

This matters because the direct route is blocked: manually attaching a Bundle to a channel is refused in read-only mode, apart from the on-call Bundle and a channel's own Bundle. A channel rule can still give Claude that access despite the refusal, so include channel rules in your audit. The Claude Tag API is in beta and available only to Claude Enterprise organizations.